**SDK version behind the Zoom plugin's raw video capture guide**

The Zoom plugin's raw video capture guide shows how to capture raw video data from Zoom meetings with the Windows Meeting SDK. It belongs to a Claude plugin for planning, building and debugging Zoom integrations, kept in Anthropic's knowledge-work-plugins repository. In its "Last Updated" line, the guide states that it is based on Zoom Windows Meeting SDK v6.7.2.26830.